A new operations analyst, Diego, has been asked to send his first monthly update to the leadership of a furniture manufacturer. He doesn't know what parts such a report should have or what should come first.

The status-report skill in the Operations plugin, from Anthropic's anthropics/knowledge-work-plugins repository, supplies a Markdown template. It opens with a title naming the project or team and the period, then the author and date:

```markdown
## Status Report: [Project/Team] — [Period]
**Author:** [Name] | **Date:** [Date]
```

Eight sections follow in a fixed order: Executive Summary, Overall Status, Key Metrics, Accomplishments This Period, In Progress, Risks and Issues, Decisions Needed, and Next Period Priorities. Diego invokes `/status-report` to get a report in this shape, which starts with the overview and ends with a numbered list of priorities for the next period.